RingCentral Phone, the Claude marketplace plugin for personal RingCentral communications, includes several tools for call logs, call recordings and message records. On its tool list these are `list_user_call_log`, `list_message_store_records`, `platform_read_user_call_record`, `platform_read_call_recording` and `platform_read_call_recording_content`. They are five of the 24 tools that the listing names.